A real-estate analytics company uses Claude Models on Google Cloud (Anthropic managed). It answers quick listing questions in an app and is adding an agent that compares neighborhoods over many steps. The developer hopes to use one model for both and let it decide when deeper reasoning is worthwhile.

That works with adaptive thinking, in which Claude determines per request whether to think and for how long. On this platform, the Messages API and Managed Agents both offer it, on the same models: Claude Fable 5.2, Fable 5.1 and Fable 5; Claude Mythos 5.2, Mythos 5.1 and Mythos 5; Claude Opus 5.6, Opus 5.5, Opus 5, Opus 4.8, Opus 4.7 and Opus 4.6; Claude Sonnet 5.6, Sonnet 5.5, Sonnet 5 and Sonnet 4.6; and Claude Haiku 5.5.

App requests can set `thinking` to `{"type": "adaptive"}`. The agent needs no switch, since Managed Agents always has adaptive thinking on.